A crossword-hint app routes easy clues to `claude-haiku-5-5` and cryptic ones to `claude-opus-5-6`. Its developer has started writing a lookup table of models that can be monitored, with a fallback logger for any that can't.

The table isn't needed. OpenTelemetry tracing in the Anthropic SDK, which emits a span (a record of one operation) for each request that the SDK sends, is available on every Claude model. One setup covers both routes: install the latest SDK and register a tracer provider before the first call.

The check that matters is the pairing of API and platform. The Messages API is available with all models on every supported platform. Managed Agents is listed, also with all models, only for the Claude API, Claude Platform on AWS, and Claude Models on Google Cloud (Anthropic managed).